Tomás is connecting a grocery chain's order platform to an assistant. The platform demands a token for each shopper, and a second internal system accepts one shared key. He has to decide where each secret goes.

The backend guide for Claude Commerce Agents (anthropics/commerce-agents on GitHub) says to keep the credential beside the identity. Whatever the backend needs to call the business's platform for a caller lives with the session and never with the model. Tomás has two places to choose from for a per-customer token: a subclass of the session context, or a store that his host application fills at sign-in and that the backend reads by customer id. The shared key is a service credential, and he passes it to the backend's constructor.